While repairing broken bucket access for an e-commerce returns bot, a developer notices that the deleted IAM roles had fixed names such as `anthropic-efs-ingest`. He has a different setup file at hand and thinks the outage is a good moment to switch over.

He should rebuild what was there. The Amazon S3 bucket is customer-owned storage for Enterprise Frontier Safeguards (EFS), in beta on Claude Platform. When its roles have fixed names, the same setup gets restored and isn't moved to a different setup file. The reference is the file that was deployed. The method depends on the tool: Terraform users rerun the apply command in the original folder with the same region and values, custom-tooling users recreate the roles under identical names, and CloudFormation users leave the stack untouched and contact the Anthropic account team at once.